Three Google Cloud projects are candidates for holding Claude safety data at a houseplant-delivery shop. In the sandbox project, a script deletes buckets weekly. In the staging project, a bot revokes any grant missing from a spreadsheet. The third has no such jobs.

Only the third suits customer-owned storage in Enterprise Frontier Safeguards (beta) on Claude Platform, which keeps a workspace's Sealed Safety Data in a Google Cloud Storage bucket in the shop's own account. The hosting project must have no automation that removes custom roles, grants, or buckets, and the first two projects each break that condition.

With the project chosen, the developer checks her machine for the two setup tools: Terraform 1.9 or later and the Google Cloud CLI. An earlier Terraform version needs an upgrade first.